The nda-review skill in Anthropic's commercial-legal plugin includes a check on how an NDA defines Confidential Information. It covers three points: scope (marked-only versus everything disclosed), marking requirements, and oral-disclosure confirmation windows. Claude applies the team's playbook position to each of them, and if the playbook is silent on any of the three, the skill tells Claude to ask.